**Handling an MCP tool that returns an image in the Anthropic PHP SDK**

An MCP (Model Context Protocol) tool result can hold images as well as text, a capability that the Anthropic PHP SDK added on 2026-12-18 in version 1.23.0. A loop over `mcp_tool_result` content in the beta types can therefore meet text blocks and image blocks, and it has to inspect the type of every item instead of treating all of them as text. Requests use the feature by replacing earlier MCP beta headers with `mcp-client-2026-11-21`.